# Architecture review: is a new pipeline needed for Security posture data?

**Proposal.** A team asked to build a dedicated collector for Security posture, the part of claude.ai Organization settings that compares the organization's Claude settings with the security controls Anthropic recommends. The collector would gather changes, feed a dashboard and restore settings that drift.

**Finding 1: the changes are already collected.** The organization has the Compliance API enabled, which is the prerequisite, and it ingests the entire Activity Feed into its security information and event management (SIEM) system. Security posture changes are recorded in that feed, so a second collector would duplicate them. The stored events answer historical questions about accepted risks: who accepted which one, on what date and until when.

**Finding 2: the dashboard needs a different input.** Risks in effect, and the result of each control, come from the Compliance API endpoint for current results. That endpoint is the one to build the dashboard on. It reads one organization per call and returns no history, so it complements the feed and cannot replace it.

**Finding 3: add a verification job.** Current results also serve to check stored events. The job should expect some differences, because the response leaves out some controls and some attestations.

**Finding 4: drop the restore feature from this design.** Security posture evaluates a list of controls and gives each one a result. It reports on settings and does not change them, so it offers no mechanism for reverting drift.

**Decision.** No new event collector. The team will build the dashboard and the verification job on current results, using a Compliance Access Key with the `read:compliance_org_data` or `read:org_audit` scope.